The shape of the work points to the coordination pattern, according to Anthropic's April 2026 article on multi-agent coordination. Agents that build on one another's findings suit shared-state. An event-driven pipeline with a growing set of agents suits a message bus. Long-running subtasks that are independent and parallel call for agent teams. Work that decomposes clearly into bounded subtasks fits orchestrator-subagent. Output where quality is critical and the evaluation criteria are explicit fits generator-verifier. Those five make up the list in "Multi-agent coordination patterns: Five approaches and when to use them."